A data analyst tags customer survey replies with a Python script built on the Claude API's Python SDK. He wants it to borrow his terminal login, so he evaluates the `ant` CLI's credential output in his shell, but the script never sees the values.

The cause is the format. `ant auth print-credentials --env` emits bare `KEY=value` lines without `export`, so they need exporting before a child process can read them. `set -a` switches on automatic export:

```sh
set -a; eval "$(ant auth print-credentials --env)"; set +a
python my_script.py
```

That output sets `ANTHROPIC_AUTH_TOKEN`, which the SDK picks up, and also `ANTHROPIC_BASE_URL` when the profile (the stored login) has one. He should unset `ANTHROPIC_API_KEY` before the `eval`, because an API key wins over the token when both are set.